**Do all the Fable models share one prompt cache read rate, so I can store it per model family?**

Store it per model version. Within the Fable family the rate isn't uniform: Claude Fable 5 bills cache reads at 10% of its base input price, which is $1 per million tokens on a $10 base, while Claude Fable 5.1 and Claude Fable 5.2 bill 2.5%.

Claude Mythos 5.1 and Claude Mythos 5.2 also bill 2.5%. A third tier of 5% covers Claude Opus 5.6, Claude Opus 5.5, Claude Sonnet 5.6 and Claude Sonnet 5.5. Each percentage applies to that model's own base input price, so Claude Sonnet 5.6's 5% of $2 comes to $0.10 per million tokens.